`ant apply` works with a deployment file that can define a scheduled deployment, the Claude Managed Agents beta feature that starts agent sessions on a cron schedule. Such a file has frontmatter followed by text, and that text is turned into the deployment's `user.message` initial event. Because a deployment requires at least one initial event to start each session's work, the text under the frontmatter serves as the message every scheduled session begins from.